# Decision Guide: Which Zoom Bot, and Which Recording?

The Meeting SDK Bot (Linux) guide in the partner-built Zoom plugin for Claude (repository anthropics/knowledge-work-plugins) frames two choices for anyone building a meeting bot.

## Choice 1: visible or invisible

A bot built on the Zoom Meeting SDK is a real attendee. Everyone can see it in the participant list, and it can read raw audio and video for recording, transcription or AI processing. The guide recommends it if any of the following describes your project:

- The bot has to be listed among the participants.
- It should interact with chat, reactions or similar meeting features.
- You need control over local recording.
- The meetings are your own, or you have user consent.

If the bot should stay invisible and only read, the guide's alternative is an RTMS bot.

## Choice 2: raw recording or cloud recording

Ask who produces the files and when you need them.

**The bot handles media itself.** Choose raw recording when the bot must process or persist media, for example by writing its own audio and video files. This path combines `StartRawRecording()` with the raw audio and video delegates, the SDK interfaces that deliver media to your code. It uses the Linux `zoom-meeting-sdk` skill.

**Zoom produces the files.** Choose the cloud-recording path when you want Zoom-hosted MP4, M4A or transcript assets after the meeting has ended. It rests on three pieces: cloud recording settings at the meeting or account level, the `recording.completed` webhook, and the recordings download API. The skills involved are `zoom-rest-api` and `zoom-webhooks`.

The guide's automatic flow shows the cloud path as an optional post-meeting step that can follow a bot's raw recording.